**Worked example: planning a cost search for an agent and a classifier**

A team is migrating two Claude-powered features from an older model and wants lower cost at equal or better eval quality. Each feature gets a model × effort grid, with tiers as rows and effort levels as columns. Before spending on either grid, the team runs the round-0 diagnostic, collecting output-token share, turns per task, and effort sensitivity.

The first feature is a coding agent. Output makes up a large share of its tokens, tasks run over many turns, and its score moves when effort changes. With all three signals pointing the same way, the team expects the cheapest acceptable cell to lie near low effort on the upper tiers and reserves its eval repeats for that area.

The second feature labels long documents in a single call. Its tokens are mostly input, and changing effort leaves the score flat. This is the exception class, where the price per token governs cost. The team expects to step down tiers rapidly and saves its repeats for the lowest rows.

An engineer proposes starting the classifier's walk at the bottom-left cell, since the answer probably lives nearby. The team declines. Both walks enter at the highest cost-plausible new-generation tier at low effort, because there a pass and a fail each prune in one clear direction, whereas a fail at the bottom left would force probes of two uphill neighbors. Starting high is also affordable, as the first probe is the top tier's least expensive cell. The team notes one risk in both plans: until a first pass creates an incumbent, rightward steps along the top row are not bounded by cost.